**Writing a fallback for stale sandboxes. If the container has expired, will retrying the identical request eventually revive it?**

No. Once a container used by Claude's code execution tool has expired, which happens 30 days after its creation, it can't be reused. A Claude API request that references it comes back with an error, and the container is not restored, so repeating that request won't help.

The fallback is to change the request: drop the `container` parameter and send it again. It then runs in a new container, whose ID appears in the response's `container` object for later reuse.

An idle container is a different case. After about 5 minutes of inactivity it is only checkpointed, and its ID still restores it within the 30-day window.